Checking an MCP OAuth credential in a vault (a stored collection of credentials) and updating a session to add a Model Context Protocol (MCP) server look like unrelated tasks in Claude Managed Agents (beta). One organization-level condition makes both of them fail. A developer who sees the two failures together can ask an organization admin whether the MCP connector was turned off in the Claude Console. The question does not apply on Amazon Bedrock, where that setting is unavailable.